# What a client can make srt-proxy spend

srt-proxy is the standalone HTTP proxy mode of Anthropic's Sandbox Runtime. An embedding host runs a workload elsewhere, such as in a VM or container, and points its traffic at the proxy, which forwards a request only when a separate process, the decider, allows it. The proxy bounds the memory and CPU that the client can make it spend, and also the time that a TLS-terminated tunnel can hold its slot while no request moves on it.

Size limits begin with the individual request. A request head may be up to 2 MiB. When the decider asks to see a request body with a `need_body` message, it sees no more than the `max` it requested, and `max` cannot exceed 32 MiB.

Buffers are limited at two levels. Across all connections, buffered request bodies and response queues may reach 256 MiB together. On any one connection, 1 MiB may be queued for the client. The per-connection bound on the request body depends on the runtime: it is 4 MiB under Bun, and under Node the runtime's own backpressure bounds it.

Plain connections are an exception to the time and count limits. They have no deadline for the request head and no idle deadline, and their number is not capped. A client can therefore keep one open indefinitely by sending nothing at all or by stopping halfway through a request head.

The reach of slot exhaustion is limited by how the proxy is deployed. srt-proxy serves a single sandboxed client, so a client that uses up its slots denies service only to itself.